Minh King's validation script flags a Claude Platform Workspace as broken because one storage setting reads `none`, even though the organization had connected its own storage. The value is legitimate. In the `BetaWorkspace` object from the Claude API's beta Create Workspace endpoint (`POST /v1/organizations/workspaces`, with `efs-2026-10-01` in the `anthropic-beta` header), it looks like this:

```json
"safeguards_storage": { "type": "none" }
```

`safeguards_storage`, inside `inference_data_privacy`, says where data retained by Anthropic's safeguards systems goes. The type `none` means that the organization's zero data retention applies, and that holds even if External Storage is still attached. This type is valid for `safeguards_storage` only, so Minh's script should accept it there and expect just `internal` or `external` for `transcripts_storage`. A recent change may not have taken effect yet.